**Dividing by zero stages**

An orchestra's librarian tool has an agent check instrumental parts for missing bars. Its progress bar divides finished stages by total stages, and it crashed on a job that announced no stages.

The announcement is the `workflow_run.created` event in Claude Managed Agents (beta). It marks the start of a workflow run, the execution of a program the agent wrote to run many agents. On it, track the run as open, show its `name`, and measure progress against `phases`. That list is always present but can be empty, so guard the division. An entry looks like this:

```json
{ "id": "wrph_01Kd3b7c9", "name": "Compare the parts", "description": null }
```

A run's or phase's `description` is `null` when the workflow gives none. Python and Rust show that as `None`, Ruby as `nil`, Java as `Optional.empty()`, and Go as `""`.